`BetaToolResultBlockParam.Content.ofBlocks` takes a list of blocks and lets a tool in the Claude API's Java SDK return a result marked for prompt caching through the beta tool runner. The text is wrapped with `Block.ofText`, and `BetaCacheControlEphemeral` provides the cache setting:

```java
String largeResult = "..."; // a long document worth caching
return BetaToolResultBlockParam.Content.ofBlocks(List.of(
    BetaToolResultBlockParam.Content.Block.ofText(
        BetaTextBlockParam.builder()
            .text(largeResult)
            .cacheControl(BetaCacheControlEphemeral.builder().build())
            .build())));
```

This code forms the body of the tool's function.